**My Claude Code session list is cluttered. A coworker says Ctrl+E hides old ones. Does that work for everyone, and how would I undo it?**

It works only if the session picker's keyboard hints show `ctrl+e`. Open the picker with `/resume` inside a session or `claude --resume` from the shell, and check the hints. When `ctrl+e` is there, pressing `Ctrl+E` archives the highlighted session, which hides it from the picker, and the same key unarchives a session that is already archived.

`Ctrl+S` shows or hides archived sessions, provided the hints show `ctrl+s`. To bring a session back, press `Ctrl+S`, highlight the session, and press `Ctrl+E`. Archiving doesn't preserve a session: Claude Code still deletes the archived transcript under its retention sweep rules.